A freelance event organizer named Tobias is trying to line up sponsors for a regional trade fair. He has a list of companies and a few names, but almost no working email addresses or phone numbers, and checking one contact database after another is eating his week.

The FullEnrich plugin in the Claude marketplace is built around this kind of gap. According to its marketplace listing, FullEnrich lets users find prospects, enrich verified emails and phone numbers, and export the results. The listing says the enrichment works as a waterfall across 25+ data providers, so the contact details draw on many providers rather than a single database. Tobias could find likely sponsor contacts, enrich them with emails and phone numbers, and export the finished list as CSV or JSON. The figure of 25+ providers and the description of the contacts as verified are the listing's own claims.